**Q: I've only heard about the Subtotal plugin for Claude doing big-picture numbers like trends. It can't drill into one order or one connection, can it?**

It can do both. Subtotal: For Brands lets you open a single purchase and see its items, prices and quantities. You can also view the activity history of a connection, which shows when the connection was created, activated or disconnected, and by whom. These detailed views sit alongside the aggregate questions, such as monthly trends, spend by retailer and average order value. Among the plugin's tools are `get_purchase` and `get_connection_activity`, whose names match these two tasks.